Separating the vault credentials of two groups takes two deployments of self-hosted Claude Managed Agents when the secrets live in a secret manager such as AWS Secrets Manager or HashiCorp Vault. The reason is scope: a server works with one identity, and that identity reads the whole name prefix reserved for it. Give the second deployment a different identity, and don't let it share storage with the first. In practice that means another key vault, or another value for `prefix` in the `secret_store` section.